Bugs and low quality are not enough to get a Model Context Protocol server delisted, but being completely broken is. A server that works badly keeps its entry, and one that is non-functioning qualifies for removal. The official MCP Registry, currently in preview, draws the line this way in its moderation policy, which leaves finer judgments to downstream subregistries such as the GitHub MCP Registry, where separate moderation policies may apply.